**Q: How many MCP tunnels do we get, and is one live as soon as it shows up in the list?**

An organization on Claude Platform can have up to 10 active MCP tunnels. That cap is counted for the organization, even though each tunnel belongs to a single workspace.

Appearing in the Claude Console list doesn't mean a tunnel is carrying traffic, because creating it establishes no connectivity. Two conditions have to be met first: your tunnel stack, running in your network, dials in with the tunnel token, and a CA certificate is registered on the tunnel. With programmatic access the stack fetches the token and registers the CA itself; in the manual flow you do both. MCP tunnels are in research preview.